**`/v1/messages` as the advisor tool's only listed data handling endpoint**

The `/v1/messages` endpoint, called with the `advisor` tool, stands alone as the applicable endpoint for the advisor tool's data handling terms. The advisor tool is a beta Claude Platform feature in which an executor model gets guidance from a higher-intelligence advisor model. Two terms attach to the endpoint: it is eligible for zero data retention, subject to restrictions on Covered Models such as Claude Opus 5.6, and it is not eligible for HIPAA.